**A conversation about fencing in one team's spend**

Two platform engineers were onboarding a research group to Claude Models on Google Cloud (Anthropic managed), the Claude API that Anthropic runs behind a Google Cloud project.

"I'll create a workspace for them and put a spend limit on it," the first said. "Any workspace but the Default Workspace accepts one."

"That restricts the workspace," her colleague answered, "but it doesn't restrict the people. IAM roles granted on the project let them use every workspace in it. To hold one team to a number, give it a Google Cloud project of its own and limit that project's Anthropic organization."

They began setup on a new project, including the two services that each calling project needs:

```bash
gcloud services enable claude.googleapis.com \
  anthropic-managed-claude.cloudpartnerservices.goog \
  --project=my-project-id
```

Once the organization was active, they opened the Spend limits page in the Claude Console, `platform.claude.com/spending/spend-limits`, which shows the usage tier's cap and accepts lower limits. **Monthly spend limit**, the organization-wide control, still displayed that cap. "On a tier without a cap it would say **No limit set**," he noted. When she entered a figure, the Console asked for a recipient, since a limit needs at least one address for spend limit emails.

"Will it stop exactly at this amount?" she asked.

"Requests return the spend limit error at the limit, but recent usage can take a few hours to be counted. Calls may keep succeeding for a while, and we pay for those. The count also uses list prices, before any discount."

She lowered the figure to leave some margin.